# How to Join a Zoom Meeting as an Attendee in an iOS App

These steps follow the iOS Join/Start Pattern, an example in the Meeting SDK skill of the Zoom plugin for Claude (`partner-built/zoom-plugin` in the anthropics/knowledge-work-plugins GitHub repository). They cover the attendee side, where the app joins a meeting without acting as its host.

**Before joining.** Register your delegates ahead of any meeting transition. A delegate is an object in the app that receives events from the SDK. The pattern states the rule as "Register delegates before initiating meeting transitions," so registration belongs ahead of the join call in step 3.

**The four steps, in order:**

1. Ask your backend for a short-lived signature.
2. Initialize and authenticate the SDK, then verify that the callback succeeded.
3. Call join, passing the meeting number, the passcode and the display name.
4. Observe the meeting status and the user/video delegate events.

Step 2 has two parts. Initializing and authenticating the SDK is the first, and checking the callback for success is the second. Both come before the join call.

Step 4 connects back to the preparation, since the user and video events that the app observes are delegate events, and the delegates were registered before the meeting transition began.

**Background recovery.** The pattern also tells an iOS app to save state for recovering from the background, and it sets a limit on how much: "Persist minimal state needed for background recovery." Keep what recovery requires and leave the rest unsaved.